Converting a regular Messages call into one that uses a beta API feature touches the types, the params and the call path. In the Anthropic Rust SDK (beta), the message below is a `BetaMessageParam` in place of a `MessageParam`, the builder states which beta is wanted, and the call no longer starts at `client.messages()`:

```rust
let params = MessageCreateParams::builder()
    .model(Model::ClaudeOpus5_6)
    .max_tokens(1024)
    .messages([BetaMessageParam::user("Hello, Claude")])
    .add_beta(AnthropicBeta::ContextManagement2025_06_27)
    .build();
let message = client.beta().messages().create(params).await?;
```

The three names to remember are `anthropic::types::beta` for the types, `add_beta()` for the beta, and `client.beta()` for the call.